After a label change, an administrator fetches a Claude session record to check the result and still sees the old value. Another session shows no labels at all, and she wonders whether the change failed.

The `tags` field of a local session in the Claude Compliance API reflects one call. It maps each tag key's text to its value's text for the tags sent with the session's latest retained inference call. A tag change therefore appears only after the session makes its next call, so an idle session keeps showing the earlier tags. She can repeat `GET /v1/compliance/apps/sessions/local/{local_session_id}` once the session has been active again.

An empty map has two possible causes. The latest call may have carried no tags, as with a call made in a project, or the organization's tags aren't served. Emptiness alone does not tell her which applies.